**Controlling which tokens the MCP Inspector keeps**

To force a fresh OAuth authorization every time the MCP Inspector runs, choose the `none` setting. To leave refresh tokens out of what gets kept, choose `access`. Doing nothing gives the default, `all`. The environment variable that takes these three values is `MCP_INSPECTOR_PERSIST_TOKENS`, and re-authorizing on each run looks like this:

```
MCP_INSPECTOR_PERSIST_TOKENS=none
```